**Showing a line under Claude's answer in Claude Code**

To put a short note such as `Done in 12 seconds` beneath Claude's answer, a Claude Code mod waits for the turn to end and returns an object with a `text` field. The note is for the main conversation. The hook (a JavaScript event handler) belongs on `turn.complete`, which also supplies `e.durationMs`, the time the turn took, and sets `e.agentId` for a subagent's turn.

```javascript
on('turn.complete', async ($, e, next) => {
  if (e.agentId) return next(e)
  return { text: 'Done in ' + Math.round(e.durationMs / 1000) + ' seconds' }
})
```